MVB Bank builds what it calls "digital workers": reusable automations that take on the bank's routine manual work. Anthropic's case study on MVB Bank counts 37 of them, of which 30 are built on Claude. Together, the case study reports, the 37 workers saved 87,000 annualized hours. MVB's employees got that time back for more complex work and for the customers they serve.